Out of habit, a developer at a moving company appends her own sorting option to the address of a plugin list request. The call has no body to get wrong, yet it is rejected as a bad request.

In the Plugins API for Claude Enterprise, `400` covers a query parameter that the endpoint does not recognize, alongside invalid input and an operation that does not apply to the plugin or marketplace. She removes the option; lists are ordered newest first anyway.

Headers are the next place to look. A request that does not send the `ce-plugins-2026-09-01` beta also returns `400` in these cases:

- its `anthropic-version` header is missing or invalid
- it sends a beta that the API does not recognize
- it sends a beta that the organization cannot access
- it sends two betas that conflict